**From First Contact to Proposal: Claude Cowork in Blank Metal's Business Development**

Blank Metal, an engineering firm that helps enterprises take AI from pilot to production, uses Claude Cowork at several points in business development (BD). Chief Revenue Officer Elli Rader described these uses in a Q&A with Anthropic.

**When leads started coming in.** For a while Rader was essentially the whole BD operation. Without Claude, she said, the firm simply could not have handled the volume, and clients who got no fast response would have been frustrated and gone elsewhere. As a new company, in her words, "we can't afford to slip in BD operations."

**When a lead arrives.** A lead processor plugin that Rader built in Cowork scores a fit rating, creates the deal in HubSpot, pulls contact info and posts a summary to Slack. Because it draws on all of the firm's plugins and custom-built skills at once, it shows how well the potential client matches Blank Metal's offer without anyone piecing that together manually.

**Before a call.** Competitive research on the prospect is pulled together so that the team walks in prepared.

**After a call.** A meeting processor skill analyzes the conversation.

**When a proposal is due.** The team generates proposals and statements of work (SOWs) in Cowork. Rader said that a drafting process which used to take multiple hours now yields a structured first draft in minutes.